SAP HANA CLI, a Claude Code plugin that supplies 150+ SAP HANA database tools, groups its key capabilities into eight categories. They are schema exploration, object inspection, data tools, performance monitoring, security, backup & recovery, system administration, and developer tools. The Claude marketplace listing describes the plugin as serving both SAP HANA Cloud and on-premise databases.